A FinOps lead must charge the platform team and the data team separately for Claude usage on Amazon Bedrock. Everything goes through Claude apps gateway, and so far he has divided one total by hand each month.

Bedrock application inference profiles let AWS billing do the division. The AWS side has three steps:

1. Create one application inference profile for each team and model.
2. Tag every profile with its team, and activate that tag as a cost allocation tag.
3. Allow the role that signs the upstream's Bedrock requests to invoke the `application-inference-profile/*` ARNs. That role is the gateway's principal (the ECS task role or EKS IRSA role), or the assumed role if the upstream sets `assume_role`.

In `gateway.yaml`, each team then gets its own model id under `models`, with its identity provider group pinned to it under `managed`. AWS billing groups the spend by the activated tag.